**The 17-row Security posture decision table**

The decision table assigns a verdict of Match, Expected, or Look into to each security control in the daily comparison of stored attestation activities with Compliance API Security posture results. Its input for a control is the response entry plus the newest stored activity by `created_at`, or none, chosen after the set-aside rules have removed what cannot be compared. A control fits exactly one of the 17 rows. The table reads a `null` `state` as `in_force`, and its last row catches all other combinations as Look into, flagged for review once.